**Q: Platforms for programmatic tool calling? Same models everywhere?**

Four platforms, each through the Messages API:

- Claude API
- Claude Platform on AWS
- Claude Models on Google Cloud (Anthropic managed)
- Microsoft Foundry (hosted on Anthropic)

The models are not the same everywhere. Programmatic tool calling, which lets Claude call your tools from code in a code execution container, has its widest list on the Claude API, with 19 models. Google Cloud (Anthropic managed) and Microsoft Foundry (hosted on Anthropic) share a list of 18, identical except that Claude Mythos Preview is absent. Claude Platform on AWS lists 15, with no Claude Mythos models at all. Check the platform and model together before you move a workload.